`approval_threshold` is a corporate action field in the handoff schema of the closing-checklist skill, part of Anthropic's corporate-legal plugin (claude-for-legal repository). The handoff schema is the format upstream skills use to pass pre-closing actions to the checklist. The skill's example value for this field is a 75% disinterested stockholder vote for §280G cleansing, and the companion field lists IRC §280G(b)(5)(B) as an example statutory source.

```yaml
  approval_threshold: "[e.g., 75% disinterested stockholder vote for §280G cleansing]"
  statutory_or_charter_source: "[e.g., IRC §280G(b)(5)(B); Charter Art. IV §2]"
```